The PR Review Toolkit plugin, published in Anthropic's `claude-plugins-official` repository, names two of its review agents for the step before a commit. Its README recommends code-reviewer, the agent for general code review, as the general quality check. It adds silent-failure-hunter, the agent focused on error handling and silent failures, but only if the changes touched error handling.